A code reviewer who sees a Claude Haiku 4.5 call to Amazon Bedrock should first ask which endpoint it targets, because the model has two Bedrock IDs:

```
Amazon Bedrock (bedrock-runtime):  global.anthropic.claude-haiku-4-5-20251001-v1:0
Amazon Bedrock:                    anthropic.claude-haiku-4-5
```

InvokeModel and Converse calls go to the `bedrock-runtime` endpoint and take the long, Bedrock-style string on the first line. For Amazon Bedrock outside that endpoint, the listed ID is the short one, `anthropic.claude-haiku-4-5`.